Anthropic's Ami Vora appeared in two sessions on May 6, 2026. One was "A conversation with Dario Amodei & Daniela Amodei," which Vora joined as the third participant. The other was the opening keynote, shared with fellow Anthropic speakers Dianne Penn, Angela Jiang, Katelyn Lesse, Cat Wu and Boris Cherny. Both sessions were part of Code with Claude San Francisco, and both are among the event's recordings.